**Handover conversation: inheriting a Claude Opus 4.5 service**

**Ravi:** The service I'm taking over calls `claude-opus-4-5-20251101` with an effort level and also `budget_tokens`. Is one of them redundant?

**Mina:** Neither is. Among models whose only thinking mode is extended thinking, Claude Opus 4.5 alone supports effort, and there the two settings cooperate. Pick the effort level that suits the task. After that, set `budget_tokens`, the thinking token budget, according to how much reasoning depth is needed.

**Ravi:** One endpoint runs without thinking. Can I drop effort there?

**Mina:** Keep it. Effort covers each output token, so it acts on plain text and tool calls whether or not thinking is enabled.

**Ravi:** How long can we stay on this model?

**Mina:** Claude Opus 4.5 is deprecated on Anthropic-operated platforms, and Anthropic's model deprecations information gives the retirement date and the recommended replacement. Partner-operated platforms decide their own retirement schedules, so check which kind hosts each deployment.

**Ravi:** Which other models would let us keep `output_config.effort`?

**Mina:** On the Claude API, the Messages API and Managed Agents share one list. In the Opus line it has 4.6, 4.7, 4.8, 5, 5.5 and 5.6 besides 4.5. For Sonnet it has 4.6, 5, 5.5 and 5.6, and for Haiku it has 5.5. Claude Fable 5, 5.1 and 5.2 are included, as are Claude Mythos 5, 5.1, 5.2 and Claude Mythos Preview.